The `code_execution_20250522` tool type supports Python only and predates the current lineup of the Claude API code execution tool. That lineup has three members: `code_execution_20250825`, which supports Bash commands and file operations, plus `code_execution_20260120` and `code_execution_20260521`. For integrations that still use the Python-only type, Anthropic provides migration guidance under the title "Upgrade to latest tool version".